`distinct_session_connector_used_count` is a session count in the connector usage data of the Claude Enterprise Analytics API. It appears in `cowork_metrics` and in `chat_cowork_unified_metrics.sessions`. The field can leave out many Cowork cloud sessions, meaning sessions that run in Anthropic-managed environments instead of on the user's machine. This undercount isn't tied to a cutoff and can occur on any date.